**Q: Server Card vs. `server/discover` in MCP: what's the difference?**

They work at different stages. According to SEP-2127, the Model Context Protocol proposal created on 2026-01-21, a Server Card provides out-of-band, HTTP-oriented discovery. Its metadata is public, cacheable and indexable, and it can tell a client where to connect. The `server/discover` RPC provides live, in-protocol discovery. It works consistently across transports, but only once an endpoint is known and reachable.

A registry that crawls domains to index servers therefore relies on Server Cards, while a client that can already reach an endpoint can call `server/discover` for live values. The two overlap in identity, endpoint and protocol-version metadata.